No tuning is needed when an application is content for the Claude Messages API to summarize at 150,000 input tokens, carry straight on with the response, and write the summary with the model's own default prompt. Those behaviors correspond to the default values of `trigger` (150,000 input tokens), `pause_after_compaction` (`false`) and `instructions` (`null`). An application gets all three by sending only `{"type": "compact_20260112"}` in `context_management.edits`, along with the beta header `compact-2026-01-12`. This is the smallest valid configuration of threshold compaction, a beta feature.